**Where the consultation falls between looking and writing**

Locating the relevant modules in a repository does not have to wait for a stronger model's input, but editing them should. An executor model on the Claude API may look around and fetch what it needs, since that is only orientation. Before it writes, settles on one reading of the task or builds on something it has assumed, it should ask for guidance. This boundary comes from the timing block that Anthropic suggests for coding tasks using the advisor tool, a beta feature of type `advisor_20260301`.